The learner-variability statement is the first closing item in Anthropic's `k12-lesson-differentiation` skill. It applies on the first output turn when Claude never asked about specific learner needs, a question the skill ties to rule R8 (scope and defaults). Claude says in chat that UDL defaults were applied, such as sentence stems and a vocabulary glossary on all three tier sheets, and invites details about multilingual learners or students with IEPs or 504 plans. It is skipped only when the teacher already gave learner information, which Claude reflects instead.